The `scribe` skill in the Zoom plugin for Claude, a reference for the Zoom AI Services Scribe transcription service, includes a routing guardrail with four rules. Uploaded or stored media that must become text goes to `scribe` first. Live meeting media without file-based upload or batch jobs goes to the `rtms` skill. The `rest-api` skill is chained when the user needs the Zoom REST API inventory for AI Services paths. The `webhooks` skill may optionally be chained for webhook signature patterns or generic HMAC receiver hardening.